When only some cells in a single-cell dataset have a cell type label, the rest are given the value "Unknown". The labels themselves belong in `adata.obs`, in a column such as `cell_type`. The bio-research plugin's `scrna_integration.md`, in its scvi-tools skill, illustrates the marking with a commented line that acts on a copied column:

```python
# adata.obs.loc[unlabeled_mask, "cell_type_scanvi"] = "Unknown"
```

This convention prepares data for scANVI, the model that extends scVI with cell type labels.